A freelance illustrator browsed Claude's catalog of ready-made task instructions and added several to try. One doesn't suit his current work, but he hesitates to drop it in case a future client needs it.

He can remove it without worry. The item is a skill, a package of instructions, scripts, and resources that Claude loads when a request matches it, and he got it from the skills directory. In claude.ai and the Claude desktop app, removing a directory skill takes it off your list, and you can add it back later.

He opens the skill from his list, opens the menu at the top of its page, selects **Remove** or **Delete**, whichever is shown, and confirms. To restore it, he browses the directory at claude.ai/customize/skills and selects **Add**. Skills he created or uploaded himself behave differently, because removing those deletes them.